Marcus, a platform engineer, has collected Claude Code hooks from several places: some he configured himself, and others arrived with plugins and skills. When a hook asked him for confirmation, he used to search through files to learn where it came from. After an update he also noticed that hooks running asynchronously had stopped announcing that they were done.

Both observations trace to Claude Code 2.1.75, released on March 13, 2026. That version added the hook's source to the permission prompt shown when a hook requires confirmation, labeled as settings, plugin or skill. Marcus can read the origin before he approves. The same release suppressed async hook completion messages by default. They were not removed: they stay visible in transcript mode, or when he starts Claude Code with the verbose flag.

```
claude --verbose
```